Storage, retention and Anthropic Human Review settings can be different for a customer after their traffic is redirected, because the destination workspace on Claude Platform applies settings of its own. Neither the customer's bucket nor their key is used there. A customer-held bucket doesn't follow the traffic: along with any key, it stays attached to the linked workspace. The destination that behaves this way is the workspace without Enterprise Frontier Safeguards (EFS).